**Full data collection** and **Balances only** are the two modes of a Commit, the on-chain data collection run in Tres Finance, as described by the tres-data-collection-commit skill in the TRES Finance plugin for Claude Code. Full data collection gathers the full transaction history and the current balances. It is slower, produces a complete ledger, and is used for first-time or complete onboarding and for historical backfill. Balances only gathers the current asset balances and no transactions. It is much faster and is useful for an up-to-date snapshot or ahead of a quick balance validation.